Sixteen is the largest number of extra parameters that a self-hosted Claude Managed Agents server can add when it exchanges an assertion for a short-lived model gateway token (`oauth_exchange` supplier). They are name-to-value entries in `inference.credentials.exchange.params`. Additional request headers for the token endpoint have their own map, `inference.credentials.exchange.headers`, where each value must be quoted. Neither map has an environment variable, so edit the settings file. To say which certificate authorities the server trusts for the token endpoint, put a PEM file's path in `inference.credentials.exchange.ca_file`.